A senior engineer named Robert shrugs when his teammate Nadia mentions Claude Code. His editor already suggests the rest of a line as he types, and he assumes this is more of the same.

Claude Code is not just autocomplete. It handles tasks that require reasoning across the repository rather than completing a single line, such as explaining an unfamiliar file, tracing a bug across services or drafting a migration plan.

The Claude Code champion kit, Anthropic's guide for engineers who help their team adopt the tool, suggests answering "Is this just autocomplete?" with a two-minute live demonstration of one such task. Nadia can sit with Robert, choose a file that he has never worked in and ask Claude Code to explain it while he watches, or have it trace a bug that crosses two of their services.